**`client.beta.sessions.events.stream` (Python SDK)**

`client.beta.sessions.events.stream` opens the event stream of a managed agent session on Claude Platform. It delivers only events that occur after it opens, so always open it before sending the kickoff message. Inside the `with` block, call `client.beta.sessions.events.send`, whose parameter is the plural `events` and takes a list.

```python
# client = anthropic.Anthropic(); session from client.beta.sessions.create(...)
with client.beta.sessions.events.stream(session_id=session.id) as stream:
    client.beta.sessions.events.send(
        session_id=session.id,
        events=[
            {
                "type": "user.message",
                "content": [
                    {
                        "type": "text",
                        "text": "Create a file in the temp directory, "
                                "count its lines, and report back.",
                    }
                ],
            }
        ],
    )
```